I run marketing for a small team and I'm tired of setting up trackers by hand. Could I just describe one to Claude and get a real spreadsheet back, or would it only give me a table of text?

You can get a real spreadsheet. Claude Sheets, released in beta on November 10, 2026, lets Claude build a spreadsheet from a prompt. What it builds can include tabs, formulas, formatting and drop-downs. A campaign tracker is one of the two requests that Anthropic gave as examples in its announcement, and a hiring budget is the other. In your case, you would ask for the campaign tracker in a prompt, and Claude can build it as a sheet.